# Design note: who holds credentials in scripted Claude Code runs

**Context.** A team runs small scripted Claude Code jobs against several model platforms. Some jobs go through a gateway, a service that forwards requests and authenticates on the client's behalf. Others authenticate directly.

**Gateway routes.** Where the gateway authenticates, each job sets the skip variable for its platform.

| Platform | Variable | Intended for |
|---|---|---|
| Claude Platform on AWS | `CLAUDE_CODE_SKIP_ANTHROPIC_AWS_AUTH` | Gateways that sign requests themselves |
| Claude Models on Google Cloud (Anthropic managed) | `CLAUDE_CODE_SKIP_ANTHROPIC_GOOGLE_CLOUD_AUTH` | Gateways that attach the credentials themselves |
| Amazon Bedrock | `CLAUDE_CODE_SKIP_BEDROCK_AUTH` | For example, an LLM gateway |
| Microsoft Foundry | `CLAUDE_CODE_SKIP_FOUNDRY_AUTH` | Proxies or gateways that inject their own `Authorization` header |

The Foundry route carries one constraint. Its jobs must not define `ANTHROPIC_FOUNDRY_API_KEY` or `ANTHROPIC_FOUNDRY_AUTH_TOKEN`, since either one causes the skip variable to be ignored. With the skip in force, Claude Code attaches no Azure credential and keeps an `Authorization` header supplied through, for example, `ANTHROPIC_CUSTOM_HEADERS`.

**Direct AWS routes.** These jobs leave `CLAUDE_CODE_SKIP_AWS_CRED_CACHE` unset. Despite the similar name, it doesn't skip authentication. Setting it to `1` switches off the in-process cache of credentials from the AWS default credential provider chain, so Claude Code resolves the chain on every API request, and an SSO-backed (single sign-on) profile contacts IAM Identity Center each time.

**Direct Anthropic API routes.** Jobs that need only shell and file access use `CLAUDE_CODE_SIMPLE=1`, the equivalent of `--bare`. They get a minimal system prompt, the Bash, file read, and file edit tools, and any MCP tools from `--mcp-config`. Each of these jobs provides `ANTHROPIC_API_KEY` in its environment or an `apiKeyHelper` in `--settings`.